**Server up or server down: choosing a testing route**

Whether the server is running decides how Claude approaches a dynamic web app. A running server leads to reconnaissance-then-action, in which the rendered page is examined first and actions follow. A server that has not been started leads to the server-lifecycle helper: Claude begins with `python scripts/with_server.py --help` and then pairs the helper with a simplified Playwright script. Both routes come from the decision tree of the webapp-testing skill in Anthropic's anthropics/skills repository.